Suppose a finance colleague should manage billing for a Claude organization, or an IT colleague should handle user management and identity, but neither should become an Owner. On Claude Enterprise, those admin areas can be delegated individually without granting the Owner role. The same mechanism also limits which groups have access to which features. The feature that provides both is custom roles (RBAC, role-based access control).